Running a Managed Agents agent autonomously takes more than the agent itself. It needs an environment to run in, credentials it can use, initial events that start each session, and a schedule if it should fire on its own at recurring times. The beta Claude API packages an agent together with these pieces as one configured instance called a deployment. A `POST /v1/deployments` request creates it, and the response is a `BetaManagedAgentsDeployment` object whose `type` is `"deployment"`.